**Adding or dropping mail sign-in on a self-hosted Managed Agents server**

Giving a self-hosted Claude Managed Agents server mail credentials takes two edits, and taking them away takes two as well. A user name with no password is a settings error, and so is a password with no user name. The server log and the `check-mail` command both report the mismatch, which you clear by supplying the missing half or deleting the half that is present, then restarting the server. The user name belongs in the `mail.username` setting, and the password belongs in the `CMA_MAIL__PASSWORD` environment variable.